**Reading `usage.iterations` in the beta Messages API**

One call to the beta Messages API (`POST /v1/messages`) can involve several rounds of sampling on Anthropic's servers. The response field `usage.iterations` breaks token use down by round. It is either null or a list in which each entry stands for one sampling iteration and holds its own input count, output count and cache statistics. The `type` field tells the four kinds of entry apart.

A `message` entry records a model sampling iteration, for example one turn of a server-side tool use loop. A series of these entries shows how tokens accumulate across the loop, and the last `message` entry is the one from which to calculate the context window size.

A `compaction` entry records the usage of a compaction operation, the server-side request that summarizes a context being closed. An `advisor_message` entry records an advisor sub-inference iteration.

A `fallback_message` entry appears when a server-side fallback model produced the returned message. It is the terminal entry of such a turn and takes the place of `message` for the iteration that completed the response. A hop that declined still produces `message` entries, and so do the earlier tool-loop iterations of the hop that served the response. The presence of this entry is the signal that a fallback model answered.

All four kinds share five fields: `input_tokens`, `output_tokens`, `cache_creation_input_tokens`, `cache_read_input_tokens` and `cache_creation`. They differ on `model`. The `advisor_message` and `fallback_message` entries carry it, `message` entries carry it but may set it to null, and `compaction` entries have no `model` field.